**Token Efficiency Audit: an overview**

Token Efficiency Audit is a plugin in the Claude marketplace, listed at claude.com/marketplace/plugins/token-efficiency-audit. Its subject is tokens, the units of text that a language model reads and writes. The listing gives the plugin two jobs: it audits token usage, and it optimizes it. That work extends across four areas, namely skills, scheduled tasks, plugins and MCP connectors. MCP stands for Model Context Protocol.

The listing also classifies the plugin. It opens with the words "SOSA Level 3 plugin" and goes on to say that the plugin "Enforces the Orchestrated pillar's efficiency requirements (O6)." Three labels appear in that wording: the level is 3, the pillar is Orchestrated, and the efficiency requirements carry the code O6. These are the listing's own terms. It does not spell out what SOSA stands for, and it does not set out the text of the O6 requirements.

Under the heading "What's included", the listing names two components. One is `token-efficiency-audit`, whose name matches the plugin's own title in lowercase, hyphenated form. The other is `token-efficiency-expert`. The two names share the prefix `token-efficiency-` and differ only in their last word. A link labeled "Add to Claude" appears on the same page.